The Monitor tool and plugin monitors in Claude Code work when telemetry is disabled, and they also work when nonessential traffic is disabled. Monitor is the tool that lets Claude watch logs and status as they change. Anthropic's changelog announced this support and gave Claude Code 2.1.310 as the minimum version needed for it.